`agents/slack-assistant.md` defines the agent for the claude-quickstarts Slack × Claude Managed Agents bridge, and it sets this policy on the toolset:

```
permission_policy: {type: always_allow}
```

The reason is that the bridge has no approval surface. A tool set to `always_ask` would idle the session with `stop_reason: requires_action`, waiting on an approval nobody can give. If you add an approval flow, such as a Slack button that sends `user.tool_confirmation`, the setup guide says to switch the risky tools back to `always_ask`.